Over a year, Hana installed many Claude Code plugins and skills for her game studio's tooling. Some of their repositories have since vanished, and she keeps a spreadsheet of links to test by hand.

Claude Code 2.1.359 (January 5, 2027) added a background check that does this work. When the source of a skill, plugin or marketplace is no longer available, Claude Code asks whether to keep or delete it. The check runs only in interactive sessions with auto-update on, so Hana won't get the question if she has switched auto-update off.

Two details explain what she may notice on her network: the check contacts each source's host, and it can use her git login for private repositories, such as the studio's internal marketplace. To turn the check off, she uses `CLAUDE_CODE_DISABLE_NONESSENTIAL_TRAFFIC`.